The policy-diff skill in Anthropic's claude-for-legal repository covers the case where Claude cannot verify that a rule is in force because no tools are connected. Claude places this banner above the header, before any content:

```
⚠️ RULE STATUS UNVERIFIED — I could not confirm this rule is currently in force. Final rules are frequently stayed, enjoined, delayed, or rescinded after publication. Do not treat any compliance date below as binding until you confirm the rule's status at the Federal Register docket or with outside counsel.
```

Each due date in the output is also tagged `[due date per published rule — status unverified]`.